`Anthropic::BaseModel` and `Anthropic::BaseTool` divide a Ruby tool between them in the Claude API's beta tool runner, which runs tools when Claude calls them. The model subclass describes the input with `required` and `optional` fields. The tool subclass provides the description through `doc`, points to the input class through `input_schema` and implements `call(input)`.

```ruby
class CalculateSumInput < Anthropic::BaseModel
  required :a, Integer, doc: "First number"
  required :b, Integer, doc: "Second number"
end

class CalculateSum < Anthropic::BaseTool
  doc "Add two numbers together"
  input_schema CalculateSumInput

  def call(input)
    (input.a + input.b).to_s
  end
end
```